In the Anthropic Python SDK, `client.beta.organization.analytics.cost.list` fetches cost rows from the Usage and Cost Analytics API. This beta request gives a Claude Enterprise organization November's cost by claude.ai project and project tag, with the Analytics API key read from `ANTHROPIC_API_KEY`:

```python
client = anthropic.Anthropic()

rows = client.beta.organization.analytics.cost.list(
    starting_at="2026-11-01T00:00:00Z",
    ending_at="2026-12-01T00:00:00Z",
    group_by=["claude_project_id", "tags.claude_project[cost_code]"],
    limit=1000,
)
```

Substitute your own tag key for `cost_code`, leave `claude_project` unchanged, and change both dates for another month.